When assembling a list of tricky tickets for a router that calls a Claude model such as `claude-haiku-5-5`, look for messages that only hint at what the customer needs, messages in which dissatisfaction could distract from the actual problem, and messages that pack several issues together. Claude might misclassify any of these. Leave room on the list for patterns specific to your own situation, because others might exist. Scenarios of this kind are known as expected edge cases.